Once every workflow run has ended and the session has gone idle with `end_turn`, two sentences will get the agent to show the plan it ran:

```text
Print the workflow that you started the run with, word for word, in one code block. Do not start another run.
```

The first sentence asks for a verbatim copy, and the second keeps the agent from launching a new run, which would come with a new plan. In Claude Managed Agents (beta), that plan is called a dynamic workflow, and the text above travels as a `user.message` event. Answering it takes a paid turn in the session.